Reclaim.ai's Claude marketplace listing includes a set of tools, the named actions it offers in Claude, whose names concern calendar events. They are `add_event`, `cancel_event`, `reschedule_event`, `change_rsvp`, `get_event_details` and `add_video_conference`. Two more listed tools have names that refer to changes: `get_pending_changes` and `apply_changes`. The same listing says that all calendar changes are drafted for the user to review.